The `eligibility_lists` resource under `client.beta.user_profiles` in Anthropic's Python SDK has `.list()` and `.download()` methods for the zero data retention (ZDR) eligibility list. Both requests work on the Claude API only, so a company on a cloud platform sends them from its organization on the Claude API. They need the `platform-efs-attestation-2026-11-05` beta, which the SDK and the CLI send without extra code:

```python
client = anthropic.Anthropic()

page = client.beta.user_profiles.eligibility_lists.list(
    policy="efs_edc_20261119",
    limit=1,
)
```